If Claude Tag doesn't use a newly connected gateway, cloud role, or authorization server anywhere, the reason may be that the connection went into a bundle made during the connect dialog, and such a bundle starts with no places assigned. An admin can pick places on the connector's page. The other route is to open the **Bundles** tab, find the bundle, fill in **Where it applies**, and finish with **Save changes**.